**My Python loop prints `row.actor.user_id` and `row.amount` from `user_cost_report`. How do I rewrite it for the newer API, ideally with a split by product?**

Replace `client.beta.organization.analytics.user_cost_report.list(...)`, the legacy Claude Enterprise per-user report, with the cost endpoint of the Usage and Cost Analytics API (beta). Filter to users and group by both actor and product:

```python
import anthropic

client = anthropic.Anthropic()

rows = client.beta.organization.analytics.cost.list(
    starting_at="2026-09-01T00:00:00Z",
    ending_at="2026-10-01T00:00:00Z",
    actor_types=["user_actor"],
    group_by=["actor", "product"],
    limit=100,
)

for row in rows:
    actor = row.group.actor
    if actor is not None and actor.type == "user_actor":
        print(actor.user_id, row.group.product, row.cost.amount)
```

Both fields in your loop move. The actor is now at `row.group.actor` instead of `row.actor`, and the amount is at `row.cost.amount` instead of `row.amount`. Before reading `user_id`, confirm that the actor is not `None` and that its `type` is `"user_actor"`.